Inheriting from `Anthropic::Internal::Type::BaseModel` gives every parameter and response object in the Anthropic Ruby SDK a shared set of conveniences. Equality is structural, so `==` returns true for two Claude API responses holding the same values. Pretty-printing works on instances and on the classes themselves. Helper methods include `#to_h`, `#deep_to_h`, `#to_json` and `#to_yaml`.

```ruby
param = Anthropic::MessageParam.new(role: "user", content: "Hello, Claude")
puts(param.to_json)
puts(param.to_yaml)
```